**Token leak, just unlinked the user. How long until each Claude token is dead?**

Three tokens, three timelines, under the beta for signing in with Claude. Once the sign-in connection ends (that's the lasting link between your OAuth app and the user's Claude account), this happens:

| Token | After the connection ends |
| --- | --- |
| Refresh token | Stops working at once |
| Access token | Stops working within a few minutes |
| ID token | Stays valid until it expires, 10 minutes after issue |

The ID token is the one to watch, since unlinking doesn't shorten its life and the 10 minutes count from when it was issued. The timing is identical whether you unlinked the app or the user did.